Updating to the newest SDK release, making a credential available where the SDK can find it, and, for C# only, having .NET 9 or later installed completes the setup for running slow Claude tools in the background with Anthropic's sample program. On a developer's own computer, a CLI sign-in provides the credential. Those are the prerequisites of Anthropic's async tool loop tutorial for the Messages API.